# Worked example: keeping Claude read-only in Microsoft 365

Priya is an Owner of a Claude Team organization. She wants colleagues to ask Claude about Outlook, SharePoint, OneDrive, and Teams content through the Microsoft 365 connector, but for now she doesn't want Claude sending mail or editing files.

Those actions come from the connector's write tools, which change content for members. Whether they're on depends partly on timing. In Team and Enterprise organizations that first added the connector after November 9, 2026, write tools are on by default. Priya's organization added it before then, which doesn't mean they're off: some or all may already be on, so she checks each tool's setting.

She goes to **Organization settings > Connectors**, opens the menu in the **Microsoft 365** row, and selects **See details**. Her page has tabs, so she opens **Tools** (the tab can also be called **Configuration**) and finds **Tool permission restrictions**, which can also appear as **Tool permissions**. No tools are listed at first, so she connects her own Microsoft account, and the list fills in.

Every row offers **Always allow**, **Always ask**, and **Blocked**. Read-only means setting each write tool to **Blocked**, so she works down the list and does that. The same rule covers write tools added to the connector later, and she plans to block those too.

Some weeks on, the team wants Claude to send email after all. Priya turns that blocked tool on by selecting **Always ask**; **Always allow** would also have turned it on. Had she wanted to undo her choice, she would have selected **X** (**Use connector default**) in the row. A colleague who prefers tighter control can still choose something stricter for their own use.